# Worked Example: Naming and Packaging Charts for a Coverage Report

Suppose the initiating-coverage skill from the `anthropics/financial-services` repository is running Task 4 (Chart Generation) for a report on Tesla, and the DCF (discounted cash flow) sensitivity heatmap happens to be the first chart drawn.

**Step 1: name the file.** Task 4 always uses this pattern:

```
chart_[NUMBER]_[DESCRIPTION].png
```

The number reflects the chart's position in the report, not the order of creation. Although drawn first, the heatmap is saved as `chart_28_dcf_sensitivity_heatmap.png`, and `chart_01_stock_price_performance.png` keeps number 01.

**Step 2: fill the required slots.** The 25 required charts use numbers 01-18 and 28-34. The first range covers stock price, revenue, company overview, milestones, organizational structure, products, customers, margins, free cash flow, operating metrics, scenarios, market size and competition. The second holds the valuation charts, from the heatmap (28) through historical valuation multiples (34). Numbers 19-27 and 35 stay reserved for the 10 optional charts, so a package with no optional charts goes from chart_18 directly to chart_28.

**Step 3: package.** All chart files go into one zip with `chart_index.txt`, a text file that lists the charts with their descriptions and categories. The archive follows the pattern `[Company]_Charts_[Date].zip`, which here gives `Tesla_Charts_2024-10-28.zip`.

**Step 4: hand off.** Task 5 (Report Assembly) extracts the charts from the zip and embeds every one of them, 25 to 35 in all, in the final DOCX report. The report needs visual density of one chart per 200-300 words, so each chart supports either a specific analytical section or visual storytelling and page density.